Can an authorization server keep its source-IP allowlist unchanged and still complete OAuth with Anthropic? Yes, provided Anthropic's back end has another way to reach `/token`, `/register` and the discovery endpoints, because OAuth fails when the allowlist blocks them. Leave `/authorize` on your existing public hostname for the user's browser, and send the backend calls through an MCP tunnel, a research preview feature of Claude Platform.